**Q: How do I connect my GCP project to Anthropic for offering EFS? And must the buckets be in the project that calls Claude?**

They don't have to be. For an Enterprise Frontier Safeguards (EFS, beta) platform on Claude models on Google Cloud (Google managed), buckets and the encryption key can sit in the calling project or another one. Every project you use must be linked in the Verification Portal (portal.anthropic.com):

1. Open **Linked accounts** and click **Link account**.
2. Select **Google Cloud** and enter the project ID.
3. Run the gcloud commands that the portal shows, then click **I've granted access**.
4. Select **Customer use** and click **Verify**.

You can't unlink a project yourself, so confirm which Anthropic organization you're signed in to beforehand.